Finishing on time, covering every balance sheet account, recording the work, separating duties, chasing open items, fixing underlying causes, using consistent templates and keeping records are eight habits recommended for account reconciliation. Their short names are timeliness, completeness, documentation, segregation, follow-through, root cause analysis, standardization and retention. Together they form the list of reconciliation best practices in the reconciliation skill of the finance plugin that Anthropic publishes in its knowledge-work-plugins repository.